After hosting an online talk on warehouse safety, a consultant can report that 300 people signed up. His client asks what else there is to show, before, during and after the hour itself.

Anthropic's marketing plugin (anthropics/knowledge-work-plugins) covers event and webinar campaigns in its `campaign-plan` skill, which lists five success metrics. Registrations measure the interest generated. Attendance rate measures conversion from registration. Engagement during the event covers questions, polls and chat activity. Post-event conversions are the leads or pipeline (revenue opportunity) that come from attendees. Content repurposing reach is the downstream audience from recordings.

Together they follow the event from sign-up through to replay. The consultant's 300 is only the registrations figure. He can add the share who attended, the questions and poll responses, the attendees who became leads, and the audience the recording reached afterward.